# Operator questions about the openshell-policy quickstart

These answers follow the open points in the ARCHITECTURE.md of Anthropic's openshell-policy quickstart (claude-quickstarts repository), which runs Claude Managed Agents tools in NVIDIA OpenShell sandboxes under a signed network ceiling.

**Can the gateway be restarted without disturbing sessions?**
No. Worker connections run through it, and OpenShell's Docker driver stops all sandboxes at gateway shutdown, so every session on the host is interrupted. The in-memory log buffer also leaves an audit gap for each sandbox the log collector held a cursor for, whether running or not. `shrink`, which helps derive policy diffs from observed use, then refuses on every profile for a full window. The document suggests it could ignore gaps on sandboxes that had no worker then.

**What happens if part of the ledger is lost?**
The ledger is the audit log, yet stops, breaker counts and the record of sandboxes made by the agentpolicy tooling are read from it. A partial loss lifts stops and replaces sandboxes. The proposed fix is a small separate store that refuses when missing, which would also permit rotating the ledger.

**Which id does `resume` use to free a work item?**
The session's id. Testing showed it matching the work id, but no documented contract guarantees that. The poller supplies the real id to `on-work.sh` in `ANTHROPIC_WORK_ID`, and recording it with every dispatch and refusal would end the assumption.

**What has not been exercised?**
The Claude reviewer has not run end to end; its agent is unpinned, its sessions have no budget, and a failure to archive them, done right after the verdict, is ignored. The Run phase, in which proposals are off, has no demo, and admission's checks have not run against the API.